**Reaching the two ends of a file by number**

Ordinary line numbers start at 1, yet Claude sometimes needs to say "through the last line" or "ahead of the first line". The text editor tool in the Claude Messages API (`str_replace_based_edit_tool`, type `text_editor_20250728`) reserves a number for each case. Reading until the file runs out is written as -1 in the end position of the `view` command's 1-indexed `view_range`, so `[16, -1]` covers line 16 onward. Adding text at the start of the file is written as 0 in the `insert` command's `insert_line`.